**What model a custom subagent gets by default**

A custom subagent in Claude Code, meaning a helper you define for a particular kind of task, follows the model of whichever conversation launches it unless something else sets its model. If your main conversation is on Opus and delegates to a `code-reviewer` subagent with no model configured, the review is done on Opus as well. To pick a different one, open the subagent's definition and give it a `model` field, for example `model: sonnet`.